# Helper and startup settings for managed MCP servers in Claude Desktop

Administrators of Claude Desktop describe organization-provided Model Context Protocol (MCP) servers in the managed configuration key `managedMcpServers`. Each entry in that list has subfields, and two releases in July 2026 added four subfields that deal with timing and helper programs.

Claude Desktop v1.19367.0 (2026-07-07) introduced `managedMcpServers[].startupTimeoutSec`. It is an integer, measured in seconds, and it caps how long the app waits for the server to start and list its tools.

A week later, v1.21459.0 (2026-07-14) added the other three. The string `managedMcpServers[].envHelper` names a helper executable for a managed stdio server, and that executable prints environment variables as JSON. The result is cached, and the integer `managedMcpServers[].envHelperTtlSec` sets the maximum age of the cached result in seconds. Its default is 300, which is five minutes.

The same release added the integer `managedMcpServers[].headersHelperRefreshBufferSec`. It applies to a different helper, the `headersHelper`, and states how many seconds before credential expiry that helper runs again. Its default is 60.

| Subfield | Type | Added in | Default |
| - | - | - | - |
| `envHelperTtlSec` | integer | v1.21459.0 | 300 |
| `headersHelperRefreshBufferSec` | integer | v1.21459.0 | 60 |

All three integer subfields count seconds, but they measure from different events. `envHelperTtlSec` limits the age of a cached `envHelper` result, `headersHelperRefreshBufferSec` counts backward from the moment a credential expires, and `startupTimeoutSec` bounds the wait for startup and tool listing.